# Claude Duet and the Claude App Compared

Anthropic offers both the Claude app and Claude Duet, a proactive agent in research preview that is powered by Opus 5.5. The two draw on the same Claude account but differ in who starts the work.

| | Claude app | Claude Duet |
|---|---|---|
| Who makes the first move | It waits for the user to open a chat | It comes to the user |
| How work proceeds | The user works on something alongside Claude | The user hands it tasks by message |

Claude Duet initiates contact by telling the user each morning what needs attention and by reaching out when a task is done or needs approval.

**What carries over.** Because Claude Duet uses the person's Claude account, the memory, skills, apps and connectors from the Claude app are present from the first message.

**How the conversation looks.** In the Claude Duet app, the user writes or speaks, with no prompts or setup, and the history lives in one thread. Claude Duet remembers earlier messages and sends back finished work, such as a doc, sheet or deck, for review.

**What they share in usage.** During the research preview, Claude Duet draws on the same plan usage limits as the rest of Claude, but it consumes them differently than a typical conversation does. Its background checks count toward the limits, and bigger jobs, like a financial model or a deck, take more model turns and background work.

**Who can get Claude Duet.** Access is through a waitlist for Claude Pro and Max subscribers in the US. Team and Enterprise plans are not included yet.